Elena writes analysis pipelines at a biotech company and needs two summary numbers printed after each integration: one for how well technologies mix and one for how well cell types are kept. The scvi-tools skill's sysVI reference, in the bio-research plugin of anthropics/knowledge-work-plugins, computes both as LISI (Local Inverse Simpson's Index) scores from scib-metrics. `ilisi_graph` gives batch LISI using the `system` column, and `clisi_graph` gives cell type LISI using the `cell_type` column. Both run on the `X_integrated` embedding, and the mean of each is printed.

```python
from scib_metrics import lisi

batch_lisi = lisi.ilisi_graph(
    adata,
    batch_key="system",
    use_rep="X_integrated"
)

ct_lisi = lisi.clisi_graph(
    adata,
    label_key="cell_type", 
    use_rep="X_integrated"
)

print(f"Batch LISI: {batch_lisi.mean():.3f}")
print(f"Cell type LISI: {ct_lisi.mean():.3f}")
```

The reference reads a higher batch LISI as better mixing and a lower cell type LISI as better preservation.